**Q: Can Claude answer "how many signups last week?" with a chart in Slack, and also help when we're on call for an incident?**

Yes, through two kinds of Claude Tag connectors, which are credentials that give Claude access to your tools from Slack channels. Read access is recommended for each.

Connect a data warehouse such as BigQuery, Snowflake or Redshift for the signup question. Claude can then answer data questions with charts in the thread, and it can produce recurring reports.

Connect monitoring tools such as Sentry, Datadog or PagerDuty for on-call work. These give Claude logs, metrics and errors to use in debugging and incident work.